A startup with a language-practice app is moving its Claude traffic from the Claude API to Amazon Bedrock, and learners have conversations in progress. The developer asks whether to truncate those chats or scrub the stored reasoning first.

He needs to do neither. Moving to another account or cloud platform works like a model switch, so the app keeps sending the full history. Preserved thinking determines which returned thinking blocks the model can use. For models whose blocks are tied to an account, such as Claude Sonnet 5.5, blocks from an account that is neither the same nor linked are dropped, unbilled, without failing the request. What counts as the account depends on the platform.

A different caution applies to Claude Code and the Claude Agent SDK: in those products, a conversation from another organization can get a 403 error.